The file download for Anthropic's zero data retention (ZDR) eligibility list, a Claude API request in the `platform-efs-attestation-2026-11-05` beta, answers some failures with a 404 error. Recover by finding the newest version again and downloading with that version's ID. Two other codes mean the same thing on the download as on the request that lists versions. A 403 error says the credential doesn't have the role these requests need, which is developer or higher. A 503 error calls for trying again.